A deputy general counsel whose team closes a large number of deals finds herself reviewing more proposed playbook changes than she wants. She would prefer fewer proposals with more confidence behind each.

The control is in the Playbook monitor settings section of the practice profile used by Anthropic's commercial-legal plugin, part of the claude-for-legal repository. The playbook is the team's record of negotiating positions, and pending updates to it are approved or rejected with `/commercial-legal:review-proposals`. The template sets these values:

```
pattern_threshold: 5
lookback_months: 12
```

The profile advises increasing the threshold when deal volume is high and fewer, more confident proposals are wanted, so she raises `pattern_threshold` above 5 by editing `~/.claude/plugins/config/claude-for-legal/commercial-legal/CLAUDE.md` directly. A team that wants earlier signals does the opposite and lowers the threshold.